On the Compliance API's Security posture endpoint, a 403 and a 404 are counted differently. The key's scope is checked before the rate limit, so a 403 for a missing scope uses no quota. A 404 counts against both the shared Compliance API limit and the endpoint's own lower limit in three situations: Security posture isn't available to the requested organization, the Security posture page has been turned off for that organization, or the endpoint doesn't serve that organization.